**Numbers for board updates, grant reports and reconciliation**

Board updates, grant reports and end-of-month reconciliation all call for fundraising figures, and a nonprofit can ask Claude to pull them in conversation. Staff can likewise have Claude locate and summarize records of donors and contacts, along with their giving history and engagement. These uses come from the Givebutter app for Claude, which connects an account on the Givebutter fundraising platform and is offered through the Claude marketplace.